`UserProfileBillingNotAuthorizedErrorDetails` is an error-details object defined in the User Profiles API, the part of the Claude platform where a platform registers its end customers so that requests can name them. The object carries a field named `error_code`, whose value is a fixed string:

```
error_code: "user_profile_billing_not_authorized"
```